The local session list in the Claude Enterprise Compliance API, `GET /v1/compliance/apps/sessions/local`, sorts by `created_at` with the newest first and breaks ties in a fixed server-side order. Each response holds at most `limit` results, which defaults to 100 and can reach 500. Pagination runs forward only: send the response's `next_page` value as the `page` query parameter of the following request, and finish when `next_page` is `null`. No `has_more` field exists in the response.